At a logistics firm, staff try to log in to AWS from inside the Claude app and get nowhere on the office network. Hana, the network engineer, had written the firewall allowlist by hand.

The firm runs Claude Desktop on 3P with Amazon Bedrock and in-app AWS sign-in. Both the sign-in flow and token refresh reach the IAM Identity Center endpoints for the region set as `inferenceBedrockSsoRegion`, so the firewall must allow these hosts:

```
oidc.<sso-region>.amazonaws.com
portal.sso.<sso-region>.amazonaws.com
```

That region may differ from the Amazon Bedrock region. When the SSO keys are set, the **Egress** section of the in-app configuration window lists both hosts automatically, and an allowlist built from that output needs no additional changes. The browser step also reaches the AWS access portal (`*.awsapps.com`) and, if Identity Center is federated, the external identity provider.